**Same host, different string, failed exchange**

An explicit port in one URL and none in the other is enough to get a JWT rejected by Workload Identity Federation on Claude Platform. So is a different scheme, or a final `/` present on only one side. Anthropic treats the issuer check as exact string equality, and a single stray character breaks it. The two values that must be identical are the token's `iss` claim and the `issuer_url` you registered for the issuer.